**Q: How do I get the reg-feed-watcher digest into Word, and what happens if the file can't be saved?**

After writing the Markdown digest, the reg-feed-watcher skill in Anthropic's claude-for-legal regulatory-legal plugin tells you the path and says you can share the file as-is or convert it to .docx with Pandoc:

```
pandoc <path> -o <path>.docx
```

The write can fail because of permissions, a missing directory you didn't authorize creating, or a disk problem. In that case the skill falls back to chat-only output and tells you so, rather than silently dropping the file request.